**Q: Endpoint and method for making a new vault? And what comes back?**

Send a `POST` to `/v1/vaults`. This is the Create a Vault endpoint of the Claude API, part of the Managed Agents beta, where a vault stores credentials that agents use during sessions. On the Claude API host the full URL is `https://api.anthropic.com/v1/vaults`. The JSON body needs a `display_name` and may include `metadata`:

```json
{
  "display_name": "Example vault",
  "metadata": {
    "environment": "production"
  }
}
```

A successful call (status 200) returns a `BetaManagedAgentsVault` object describing the vault you just made. It includes the vault's unique `vlt_...` ID, its name, its metadata and its timestamps. Anthropic's example request sets the beta header to `anthropic-beta: managed-agents-2026-04-01`.